Two teammates at the same company, both already Members of the Model Context Protocol (MCP) project, offer to vouch for their colleague Ana so that she can join the GitHub organization. She assumes two votes are enough.

Under SEP-2148, the MCP Contributor Ladder (a Specification Enhancement Proposal created 2026-01-15, Final status), they are not. Advancement to Member is approved by 2 existing Members or higher, and those two must come from different organizations. The alternative is approval by 1 Core Maintainer or Lead Maintainer. Ana can keep one teammate and find a second backer from another organization, or ask a single Core or Lead Maintainer.

The next rung works differently. To become a Maintainer, the role with merge privileges for owned areas, she would need 1 sponsor who is a Maintainer or Core Maintainer, plus approval from the Core Maintainers.